**The gateway pods for our Claude Enterprise MCP tunnel are finally gone. We skipped `helm uninstall` as we don't use Helm directly. Is the stack step done?**

Not yet. Scaling to zero and waiting takes care of the pods, but without `helm uninstall` you have to finish the removal yourself. Now that the pods have disappeared, the timing is right, and the action depends on how the install is managed:

- **Argo CD:** delete the Application belonging to this install.
- **`kubectl apply`, including Kustomize:** delete from the cluster the resources defined in this install's manifests.

Do the same for any other such install, always after its pods are gone, before moving on to archiving the tunnel.